**Q: I want a status page that refreshes itself every morning. How do I set that up with a Claude Code scheduled task?**

Publish the page as an artifact first, then give that already published artifact to the scheduled task. A cloud scheduled task (formerly called a routine, and in research preview) is a saved Claude Code configuration that runs automatically, so a morning schedule can keep the page current.

When a run finishes or stalls without updating the artifact, open that run from the task's detail page. Either a permission prompt is waiting there for your answer, or you can see what Claude couldn't change.